**One exact command or a family of commands**

If you allowed `Bash(npm run build)` in Claude Code and `npm run build --watch` isn't covered, the cause is that a Bash permission rule without a wildcard matches one exact command. To cover related commands together, write the command you want Claude to run and replace the parts that vary with a character that stands for any text, including spaces. That character is `*`, and it works at the beginning, middle, or end of the rule, as in `Bash(npm run *)`.